**Is it true the SonarQube plugin for Claude handles security checks as well as code quality?**

That's correct. The coverage of SonarSource's SonarQube plugin, listed in the Claude plugin marketplace, spans five areas: code smells, duplication, complexity, SAST and secrets detection. The first three concern code quality. The last two concern security: SAST stands for static application security testing, and secrets detection looks for content that matches secrets patterns. This coverage extends across 40+ languages. The mix fits the plugin's stated purpose, which is to automatically enforce SonarQube code quality and security in the agent coding loop.